**I'd rather not close this terminal after my `ant` CLI admin work, since it has a lot of history. How do I get it back to normal?**

Reverse the two environment changes by hand. The admin sign-in steps ran `unset ANTHROPIC_API_KEY` and exported `ANTHROPIC_AUTH_TOKEN`, so drop the token and, if you use an API key, set it again:

```bash
unset ANTHROPIC_AUTH_TOKEN
export ANTHROPIC_API_KEY=sk-ant-api03-...
```

Both changes applied only to the shell where you ran them, so the variables in your other terminals were never touched. Closing the shell is the alternative and undoes both.

The active profile is a separate cleanup, because the sign-in changed it for your other shells too. Switch back, for example with `ant profile activate default` if `default` was active before.